Should a research tool answer instantly, or take several minutes and do more? A product designer at a travel startup keeps arguing this with her team and wants a precedent from a company that faced the same choice.

Genspark's early history is one. It launched out of stealth in mid-2024 as an AI search product. It then expanded into parallel search and into asynchronous deep research, meaning work that ran in the background for several minutes and emailed the user a finished analysis.

Kay Zhu, Genspark's co-founder and CTO, gave the reason: "If we positioned the product as search, it needed to return to the user in one second, or at most ten seconds. Ten seconds was too short for the system to do meaningful work." The team kept lengthening the runtime because each expansion let it tackle harder problems for users.